**Design review: can we still assume the server checks tool arguments?**

*Our architecture doc says the Claude API vets tool inputs before they reach us. We now set `eager_input_streaming: true` on our `write_file` tool for streamed requests.*

That assumption no longer holds for that tool. By default the API buffers each input parameter and validates it before emitting it. The eager flag removes the buffering, so the parameter is neither validated nor coerced, and checking becomes your client's job.

The flag doesn't create bad input. Under the buffered default, the same broken parameter would have reached you as a single string value. Eager mode moves the failure to the client.

One exception: on Claude Opus 5.6 and Claude Sonnet 5.6, a tool that also sets `strict: true` is still checked, and its input can arrive all at once at the end.